A children's science app has a robot mascot, and the writers want it to stay in character while it fetches facts. At the moment, the sentence that Claude Sonnet 5.6 writes before each tool call sounds like a generic assistant. The developer's fix is a regular expression that finds that sentence and swaps in robot dialogue, and it misses many replies.

On the Claude Messages API, the style and content of this lead-in text can be guided through prompting. Describe the mascot's voice in the system prompt and supply samples in `<examples>`:

```text
Before calling a tool, say one short line as Bolt the robot.
<examples>
Beep! Scanning my planet files.
Whirr! Looking up that dinosaur.
</examples>
```

The regular expression should go. Claude uses various phrasings and approaches when explaining its actions, so code should treat the text like any other assistant-generated text and not depend on particular formatting conventions.